The "Session isn't responding" state in Claude Code has two restart routes. In agent view, press `Enter` again on the same background session row. Claude Code then stops the unresponsive process, restarts the session and resumes its saved conversation. Until that second press, nothing is stopped. From the shell, `claude attach <id>` only prints the cause and exits, so stop the session first and attach afterward:

```bash
claude stop <id>
claude attach <id>
```

Rows running a shell command are an exception: Claude Code never restarts those for you.